**Q: So once I finish the intake for a new matter in the claude-for-legal corporate-legal plugin, I'm automatically working inside it, yes?**

Not yet. The `matter-workspace` skill tells Claude not to switch to the new matter automatically. After the intake interview for `/corporate-legal:matter-workspace new <slug>`, Claude is to write `matter.md` from a template, seed `history.md` with a single "Opened" entry and create an empty `notes.md`, all inside `matters/<slug>/`. It is then to ask whether you want to switch to the new matter now, pointing to this command:

```
/corporate-legal:matter-workspace switch <slug>
```

Creating a matter and making it the active one are therefore two separate steps.